Anthropic support handles account, billing, and subscription problems for Claude Code users; these go to support instead of through the Claude Code troubleshooting steps. The article "How to get support" at https://support.claude.com/en/articles/9015913-how-to-get-support lays out the steps for making contact. It also states who can reach a human agent on each plan.